Keeping client information protected while a firm still gets AI-driven discovery over its data is handled, according to a Claude marketplace listing, by making access depend on permissions. That claim belongs to the Flourish Financial listing and concerns the Flourish MCP Server, the server that lets financial advisors view client details, manage invitations and review account information from within Claude.